`get_trial_details`, a tool of the ClinicalTrials.gov connector for Claude, retrieves comprehensive protocol information for a specific trial. Its input is the trial's NCT identifier, which picks out the study in the registry. The tool returns the full eligibility criteria (inclusion and exclusion), the study design and methodology, and the primary and secondary endpoints with their measurement timeframes. It also supplies all study locations with contact information, sponsor details, enrollment targets and links to published results.